Questions such as "can we use AI for X", "is this approved", "what do we need to do to use AI for X" and "triage this use case" are the requests that one skill in Anthropic's claude-for-legal repository is written to handle. A user passes it either a description of one use case or "batch" for a list, as its argument hint shows:

```
argument-hint: "[describe the use case, or 'batch' to triage a list]"
```

That skill is use-case-triage in the ai-governance-legal plugin, invoked as `/ai-governance-legal:use-case-triage`.